**Managed settings, OpenTelemetry metrics and `ConfigChange` hooks**

Managed settings, OpenTelemetry metrics and `ConfigChange` hooks each serve team security in Claude Code. Managed settings enforce organizational standards. OpenTelemetry metrics let the organization monitor Claude Code usage. `ConfigChange` hooks audit or block settings changes made during sessions. Two further practices round out the recommendations: sharing approved permission configurations through version control, and training team members on security best practices.